**Enterprise analytics base URL and headers?**

*Have my Analytics API key. Where are the Claude Enterprise Analytics API endpoints, and what headers does cURL need?*

All the endpoints sit under this base path:

```
https://api.anthropic.com/v1/organizations/analytics/
```

A cURL request needs two headers. Put the Analytics API key in `x-api-key`, and include `anthropic-version` to state the API version. The key has to be an Analytics API key, meaning an Enterprise Admin API key created in claude.ai with the `read:analytics` scope. A Console Admin API key (`sk-ant-admin01-...`) can't call these endpoints. For individual endpoints, their parameters, request examples, and response schemas, consult the Claude Enterprise Analytics API reference.